`GoogleCloudBackend` is what Java calls the beta SDK client for Claude Models on Google Cloud (Anthropic managed), the client known as `AnthropicGoogleCloud` in Python and TypeScript. It resolves Google credentials and builds the base URL. The remaining languages use these names:

| Language | Client |
| --- | --- |
| C# | `AnthropicGoogleCloudClient` |
| Go | `googlecloud.NewClient()` |
| PHP | `Anthropic\GoogleCloud\Client` |
| Ruby | `Anthropic::GoogleCloudClient` |
| Rust | `google_cloud::Client` |